`/social-content-engine` and `/marketing-monday` are two marketing workflows in Claude for Small Business. The first keeps the posting calendar full, and the second runs on a weekly schedule for the numbers and reviews. Together they draft next week's posts in the owner's voice with on-brand graphics, cut into every format the channels need. They also put last week's sales by channel on one page with marketing results and draft replies to new reviews. Posts and review replies are staged for the owner's approval.